An integrations engineer suspects that a sync job spent its afternoon calling a partner's API again and again. One earlier run tried six times, and today's tried dozens of times. She wonders how either would look on a chart.

The time chart in Anthropic's claude-tag-oncall plugin includes zooms with a waterfall, a panel with one row per step sorted by start time. The plugin's charts reference says retry attempts are drawn as separate rows, so that a retry loop reads as a staircase. The six-attempt run would appear as six rows stepping down and across.

That treatment holds up to about 20 attempts. Past that, the run is collapsed into one row labelled "N attempts × T s", giving the number of attempts and the seconds for each. Today's run of dozens would be a single row with that label.